**How an owner's limit on a tool is represented in the beta Connectors API**

In an organization on the Claude Platform, an owner can set an upper limit on what members may allow for a given tool. A tool with no individual entry falls under the entry marked `*`, which covers all tools lacking their own. The beta Connectors API, part of the Organization API, describes this per-tool maximum with the object named `BetaConnectorToolPolicy`.